A platform engineer named Hiroshi is writing a runbook for his university's research computing group. He wants one entry for every cause that can be recorded when trace export to their collector gets shut off, so he needs the complete list.

For the `anthropic_telemetry_destination` resource in the Anthropic Terraform provider, that list lives under `state.disabled.reason`, the attribute that records whether a caller or the API disabled an OpenTelemetry destination and, if the API did, why. It has four nested attributes:

- `caller`
- `invalid_address`
- `redirect`
- `sustained_failure`

All four are read-only, so none of them belongs in a configuration file. Hiroshi gives each one its own runbook entry under its full path, such as `state.disabled.reason.sustained_failure`. He adds a note that a destination the API disabled is enabled again through the Console or the API, since Terraform does not change `state`.